Mr. Okafor teaches secondary school history and wants Claude to give feedback on an essay. His prompt contains a marking rubric, a model answer and the student's work, all as plain paragraphs. For the feedback to make sense, Claude needs to grasp that the rubric is the yardstick, the model answer is an example, and the essay is the thing being assessed.

XML tags suit this. Labels that wrap each block act as delimiters that help Claude parse different content types, and they improve its ability to understand how the parts of a prompt relate to one another.

```
Assess the student essay against the rubric.
Use the model answer as an example of strong work.

<rubric>
...
</rubric>

<model_answer>
...
</model_answer>

<student_essay>
...
</student_essay>
```

His instructions can now refer to each part, and each part is clearly marked off under a matching name.